If a new upload isn't reaching members of a Claude Team or Enterprise organization, one possible cause is an earlier rollback. Once a plugin in a manual marketplace has been reverted, members keep the older version until an admin marks a different one as current. Both moves happen in the plugin's version history, through "Revert to this version" or "Make this the current version." These actions remove nothing, and individual versions cannot be deleted.